To tune when a city-council meeting analyst condenses its history, a developer wants to know how big the conversation is right after the condensing. He has been estimating from the character length of the summary.

The response already says. With threshold compaction on the Claude Messages API (beta, header `compact-2026-01-12`), `usage.iterations` lists each sampling step, and the last entry's token counts show the effective context size once the summary has replaced older content.

```json
"iterations": [
  { "type": "compaction", "input_tokens": 180000, "output_tokens": 3500 },
  { "type": "message", "input_tokens": 23000, "output_tokens": 1000 }
]
```

Here the summarizing step read 180,000 input tokens, and the reply that followed worked from 23,000. The 23,000 figure is the post-compaction size. Use the final entry for size; use the sum of all entries for billed tokens.